A hotel group is opening a new property, and its telecom administrator, Rafael, wants to set up the reservations team's waiting line for callers by script, then adjust or retire it later.

The Zoom Phone API handles this through its Call Queues tag, a group of 17 operations in total. The Phone reference in the partner-built Zoom plugin (in Anthropic's knowledge-work-plugins repository) lists five core ones, shown with their operation IDs:

```
GET    /phone/call_queues                 listCallQueues
POST   /phone/call_queues                 createCallQueue
GET    /phone/call_queues/{callQueueId}   getACallQueue
PATCH  /phone/call_queues/{callQueueId}   updateCallQueue
DELETE /phone/call_queues/{callQueueId}   deleteACallQueue
```

Rafael checks what exists with `listCallQueues` and creates the new queue with a POST to the same path. Once he has a `callQueueId`, GET returns the queue's details, PATCH updates them and DELETE removes the queue. The remaining 12 operations cover members, phone numbers, policies, analytics and recordings.